Aisha runs a browser workflow for a clinic's supply orders. She saved the label of a button from the catalog page, moved on to the checkout page, and wonders whether the saved label still points at anything.

In the Claude Messages API, that label is an element reference, carried in a `BrowserRefTarget`:

```json
{ "type": "ref", "ref": "ref_7" }
```

A reference comes from a prior `read_page` or `find` result, and two limits apply to it. It is scoped to the tab that produced it, so a reference from one tab does not identify an element in another tab. It also becomes stale after navigation or a major re-render. Moving to checkout was a navigation, so Aisha's saved `ref_7` is stale. A current reference has to come from a new `read_page` or `find` result on the checkout page.